Every quarter, a strategy analyst at a retailer rebuilds her competitor benchmarking spreadsheet from a blank file, and every quarter the executives skip the same columns. She wants to stop repeating both the effort and the unused content. The comps-analysis skill in Anthropic's financial-services repository, which teaches Claude to build comparable company analyses (comp analyses), states that "The best comp analyses evolve with each iteration."

From that claim the skill draws three pieces of advice: save templates, learn from feedback, and refine the structure based on what decision-makers actually use. For the analyst, that means keeping this quarter's file as a template, noting what the executives say about it, and reshaping the layout around the columns they rely on. One of the skill's review questions helps gather that feedback, since it asks whether stakeholders requested metrics that were not included.